**Design note: a dashboard grouped by Security posture section**

This note covers a dashboard that displays the controls returned by the Compliance API's Security posture results endpoint, grouped by each control's `section` field.

*Grouping.* There are 10 section values: `identity_access`, `data_privacy`, `capabilities`, `connectors_integrations`, `chats_desktop_mdm`, `cowork_admin_console`, `cowork_desktop_mdm`, `claude_code_admin_console`, `claude_code_managed_settings` and `healthy_adoption`. The list can grow. The dashboard therefore builds groups from the values it receives, and an unrecognized value becomes its own group instead of causing an error.

*Row identity.* Each row is keyed by `id`, such as `sso_enabled`, because that identifier is permanent and shared by all organizations. The key cannot be `setting_name`, which names the effective-settings entry that a control reads: it is `null` for controls that read no entry, and two controls may share it.

*Labels.* `display_name`, `current_value` and `desired_state` are shown as received. They are English text whose wording can change, so no logic depends on them. Empty cells are expected. A manual control has a `null` `current_value`, as does a control for which no value was read, and `desired_state`, the recommended value, is `null` when the organization has none.

*Result column.* Row color comes from `rating`, the control's result, and the row also shows `status`, the reason behind it. Showing both matters for a row like `failed_check_accepted_risk`, which is rated `passed`.

*Raw comparisons.* Where the dashboard must compare actual values, it looks up `setting_name` in the same organization's effective settings and tolerates an empty result.